**One of my Claude Code hooks keeps blocking a command and I can't tell why. I assumed the session transcript would record the hook's reasoning, so I just need to read it more carefully, right?**

No, the transcript won't answer that question. Claude Code's transcript files show what Claude did, but they don't show why a hook approved or blocked an action. A hook is a custom shell command that runs when a targeted event occurs, and its decision logic lives in your own script. For that reason, Anthropic's December 11, 2025 article on configuring Claude Code hooks recommends adding logging to the hook scripts themselves when you need hook-specific debugging. One option it describes is a small bash wrapper around your tool that logs the additional information.